The `/analyze-option-vol` command of the LSEG Financial Analytics Plugin computes realized volatility in step 5. It calls `tscc_historical_pricing_summaries` with these parameters:

```
interval: "P1D"
tenor: "1Y"
```

Using that price history, it calculates close-to-close realized vol, meaning volatility measured from one closing price to the next, over 20-day, 60-day and 90-day windows. Each result is then compared with the matching implied vol tenor.